Signed URLs can be refreshed mid-conversation without breaking the Claude API's prefix check. On models with preserved thinking, a request fails that check when a change to the system prompt, tools or an earlier message has made later thinking invalid. For a file sent by URL, the API compares the bytes it fetched rather than the address. Replacing an expired signed URL with a newly signed one is therefore fine, provided it points to the same file.